**Comparison: three requests to Numbers Game – Square**

Accounting firms use the Numbers Game – Square plugin, listed in the Claude marketplace as NumbersGame MCP Square, for tasks that arise at different points in work for a client. Three of them differ in when they apply, what they look at and what they produce.

| | Getting an account ready | Booking payouts and fees | Chasing what's owed |
|---|---|---|---|
| Situation | A Square account is new | Square payouts need booking | Square invoices are past due |
| Subject | Locations, catalog categories, payout destinations, ledger accounts | Each Square payout and the bank | Invoices, customers, subscriptions |
| Result | One read-only look | Payouts matched, fees recorded | Invoices by days past due |

Getting a new Square account ready to book is read-only. In a single look, the firm sees the account's locations, the catalog categories together with 30 days of sales, the payout destinations, and whichever ledger accounts remain to be mapped.

Booking payouts adds to the client's books. Every Square payout is matched to the bank, and its processing fees are recorded. Payouts therefore figure in two of the three requests: their destinations appear in the first look, and the payouts themselves are matched when booked.

Chasing what is owed starts from Square invoices shown by the number of days they are past due, and the firm can also ask for customers, invoices and subscriptions. If the follow-up involves a change inside Square, such as cancelling an invoice, the change is previewed and happens only after the user confirms it.